**Q: I heard the math-proof siege judge screens worker answers. So it grades them and drops the ones with wrong math?**

A: No. The plan brief of `/math-proof:siege` calls this step "screening, not grading": a wrong, weak or incomplete answer is still marked OK. From round 2 on, the judge, the sub-agent that plans each round, screens first. As it reads the previous round's result files, it checks that each is a genuine attempt at its query. A file fails if it is a refusal, an empty or near-empty file, off-topic text, or work on a different problem. Such files are marked DEGENERATE, and the judge ignores them for the rest of that planning step, including the summary and ledger updates.